Creative, animated, media-rich website designs that needed zero iterations arrived within weeks, according to an Anthropic case study, once an engineering team set out to fix designs that users called outdated. The method was hundreds of experiments that varied three things: system prompts, context layers and research inputs. The model being tuned for high-quality visual output was Claude Sonnet 4.5, and the team belonged to Rocket, the single-prompt website generator.